**Can I use async tools on Bedrock or the other clouds?**

*Our service calls Claude through Converse on Amazon Bedrock (bedrock-runtime). I'd like to answer slow tool calls early and send results later. Will that work as is?*

Not through Converse. On Amazon Bedrock (bedrock-runtime), async tools work only through InvokeModel, and they aren't available in AWS GovCloud. You would need to make those calls with InvokeModel.

Async tools on the Messages API have stable status on the Claude API, Amazon Bedrock, Amazon Bedrock (bedrock-runtime) with those limits, Claude Platform on AWS, Microsoft Foundry, and Claude Models on Google Cloud in both its Anthropic managed and Google managed forms. The supported models differ between platforms.